# Customer-held buckets in Enterprise Frontier Safeguards: who does what

Enterprise Frontier Safeguards (EFS) on Claude Platform supports an arrangement in which a company serving its own customers lets one of those customers hold the storage bucket. This page calls that company "the platform." The bucket is either Amazon S3 or Google Cloud Storage.

The work is divided in three. The platform registers the customer's bucket with Anthropic. The customer creates the bucket, along with any key. The platform then links a workspace to that customer.

Several conditions must hold before registration begins. The person doing it needs the Organization Admin role. The customer must already be onboarded, and Anthropic must have approved the customer's user profile. The platform's organization must have checked its access to EFS. If the platform will also register the customer's key, it checks access to customer-managed keys as well.

Registration depends on details that only the customer can supply, and they differ by cloud:

| Bucket type | What the customer sends |
|---|---|
| Amazon S3 | New bucket name, region, AWS account ID |
| Google Cloud Storage | New bucket name, region, Google Cloud project number, project ID |

The region should not be chosen blind. Before an S3 customer picks one, the platform sends the list of supported AWS regions and the check for an AWS organization policy that blocks Anthropic. A Cloud Storage customer receives the supported Cloud Storage regions and the organization policies to check.

One further step applies during the beta: the platform talks to its Anthropic account team before attaching the customer's bucket or registering their key.